**`FlexibleOrchestrator`**

`FlexibleOrchestrator` is the Python class that coordinates the workflow in the Claude Cookbook orchestrator-workers recipe of December 19, 2024. Its constructor takes two prompt templates, `orchestrator_prompt` and `worker_prompt`, plus an optional `model` that defaults to the recipe's `MODEL` constant, `"claude-sonnet-5-5"`. The `process(task, context=None)` method contains the main coordination logic, calling the orchestrator LLM first and the worker LLMs afterward.

```python
class FlexibleOrchestrator:
    def __init__(
        self,
        orchestrator_prompt: str,
        worker_prompt: str,
        model: str = MODEL,
    ):
        self.orchestrator_prompt = orchestrator_prompt
        self.worker_prompt = worker_prompt
        self.model = model
```